# How to write an `inputSchema` for an MCP tool

Every Model Context Protocol (MCP) tool describes its arguments with a JSON Schema in `inputSchema`. These steps follow specification version 2026-07-28.

**1. Pick the dialect.** Leave out `$schema` and the schema uses the default dialect, JSON Schema 2020-12:

```json
{
  "name": "calculate_sum",
  "description": "Add two numbers",
  "inputSchema": {
    "type": "object",
    "properties": {
      "a": { "type": "number" },
      "b": { "type": "number" }
    },
    "required": ["a", "b"]
  }
}
```

If you need draft-07, declare it explicitly by adding `"$schema": "http://json-schema.org/draft-07/schema#"` inside `inputSchema`, next to `type` and `properties`.

**2. Cover tools that take nothing.** A tool without parameters can use an object schema that refuses extra properties:

```json
{
  "name": "get_current_time",
  "description": "Returns the current server time",
  "inputSchema": {
    "type": "object",
    "additionalProperties": false
  }
}
```

**3. Check arguments on the server.** Publishing a schema does not finish the job, because MCP servers MUST validate all tool inputs. The same set of mandatory security duties also requires proper access controls, rate limiting of tool invocations, and sanitizing of tool outputs.

**4. Expect checks on the client side.** MCP clients SHOULD validate tool results before handing them to the language model. When a client validates tool inputs against `inputSchema`, or outputs against `outputSchema` (the optional schema for a tool's structured results), it SHOULD follow the specification's `$ref` resolution requirements.